The Scopes step of Managed authorization setup for a Claude connector sets which permissions Claude can request when members connect. Whatever the admin chooses there applies to every role selected on the Roles step. Narrowing permissions for one specific role is done elsewhere, on that role's Connectors tab. The step belongs to Enterprise-managed auth, available on Team and Enterprise plans.